The deployment template for a freight-tracking dashboard has a field that asks where each service is reached. The developer adding Claude summaries of shipment delays doesn't know what to enter there.

The answer depends on which offering the dashboard uses through its Google Cloud project.

With Claude Models on Google Cloud (Anthropic managed), in which Anthropic operates the Claude API, the location is `global`. The template can hold that value.

With Claude Models on Google Cloud (Google managed), in which Google operates Claude models as part of Agent Platform, there is a choice among three endpoint types: global, multi-region, or regional. Agent Platform hosts include `aiplatform.googleapis.com`, `aiplatform.us.rep.googleapis.com`, `aiplatform.eu.rep.googleapis.com`, and `{region}-aiplatform.googleapis.com`. A team that wants to call a multi-region or regional endpoint should therefore look at the Google managed offering, since the Anthropic managed one uses `global`.